**If I call `logoff()` when my screen closes, that's all the cleanup Zoom Contact Center needs on Android, isn't it?**

No. In the Contact Center Android SDK lifecycle guide in the partner-built Zoom plugin, part of Anthropic's knowledge-work-plugins repository, `logoff()` is the call to make when you need to stop callbacks. Teardown has its own call, which belongs in teardown paths such as `onDestroy`:

```
releaseZoomCCService(key)
```

The guide lists three steps for ending and cleanup. End the engagement with `endChat` or `endVideo` when needed, call `logoff()` when callbacks have to stop, and call `releaseZoomCCService(key)` during teardown. The first two depend on what your app needs at that moment.